**Questions developers ask about plugin scopes in Claude Code**

Claude Code's `enabledPlugins` setting switches plugins on or off by `plugin-name@marketplace-name`. The same key means something different in each settings file.

*I cloned a repository whose `.claude/settings.json` enables a plugin. Why don't I have it?*
Project settings turn a plugin on for everyone in the repository, but they install nothing. Each user has to install the plugin.

*I set that plugin to `false` in `~/.claude/settings.json`, and it is still on. Why?*
User settings are for personal plugin preferences, and project settings outrank a `false` there. Put the opt-out in `.claude/settings.local.json` instead:

```json
{
  "enabledPlugins": {
    "code-formatter@team-tools": false
  }
}
```

*Will that local override reach my teammates?*
Local settings are per-machine overrides, and the file is gitignored when Claude Code saves a setting there.

*I added the local `false`, and the plugin remains enabled. What else could be turning it on?*
Check whether your organization's managed settings enable it. Managed settings override local settings, so a plugin enabled there stays on regardless of what your local file says.

*A plugin is missing from the marketplace, and I can't install it. Was it removed?*
One possible cause is policy. In managed settings, `enabledPlugins` applies across the organization, and a plugin set to `false` there is hidden from the marketplace and blocked from installation at every scope.

*Which check should come first when I want to opt out?*
Find out which settings enable the plugin. If project settings do, the local file solves it. If managed settings do, the plugin stays on.